On a build server where federation variables and cloud platform settings are both present, the Anthropic CLI (`ant`) chooses Workload Identity Federation over the platforms, yet a profile named with `--profile` or `ANTHROPIC_PROFILE` outranks federation. If only platform settings remain, the last to be tried is Amazon Bedrock (2.15.0 or later), preceded by Microsoft Foundry (2.6.0 or later), preceded by Claude Platform on AWS. The platform checked first is Claude Models on Google Cloud (Anthropic managed).